eSentire, a managed detection and response (MDR) provider, recorded an average of 6 minutes per agentic investigation on its Claude-powered Atlas platform, according to Anthropic's customer case study on the company. For context, the case study gives the global industry median for attacker dwell time, the period an attacker remains inside an environment, as 11 days.